**Questions and answers on the report-builder skill's gotchas file**

*What is the file?*
It is a reference document belonging to report-builder, one of the skills in Anthropic's Small Business plugin in the anthropics/knowledge-work-plugins repository on GitHub. It collects ways a report can appear sound while being quietly wrong.

*Why does it single out errors that are hard to see?*
The file regards them as the dangerous kind because small business owners send these reports on to banks, boards and accountants.

*How many failure modes does it cover?*
There are seven. Four involve how figures are compared or combined: measuring a partial period against a full one, counting one sale twice, letting a group vanish where a zero should appear, and publishing grouped rows that do not tie to the total. The other three are re-interviewing the owner about a saved report, supplying a plausible number in place of a missing one, and leading with the table.

*What should Claude do when an owner asks for a report by name?*
Claude is told always to read `saved_reports.md` first and, if the report is saved there, to run it without asking again about metrics or period. The skill promises "describe it once." The file says that posing the same five questions each month breaks that promise and the owner stops using the skill.

*How should a report open?*
It should begin with the one sentence that matters, followed by three headline metrics and three findings, with the remaining detail placed in the workbook. The bad example opens with a 40-row table and puts the summary underneath. Owners request a report because they want a decision, and a wall of numbers returns to them the analysis they were trying to hand off.